**Customer-managed encryption keys: the basic model**

Customer-managed encryption keys (CMEK) change who holds the key that protects certain data Claude stores. An organization creates a key in its own cloud key service, which can be AWS KMS, Google Cloud KMS, or Azure Key Vault. Anthropic then uses that key to encrypt certain data at rest, meaning data in storage.

The organization keeps control of the key throughout. It can rotate the key, audit how the key is used, and remove Anthropic's access to it.

The word "certain" matters, because CMEK does not place everything under the customer's key. Three things depend on the product in use, such as Claude Platform or Claude Enterprise:

- what the customer's key encrypts,
- what stays under Anthropic's key,
- which features turn off or change.

An organization that uses both Claude Platform and Claude Enterprise therefore has to look at coverage for each product separately.

Coverage also has a limit in time. A customer-managed key protects only data written after the key takes effect. Anything written before that moment falls outside its protection, so the point at which the key takes effect divides stored data into an earlier part that the key does not cover and a later part that it can cover.

CMEK is an optional feature. An eligible organization that wants it contacts its Anthropic account team to have it turned on.